**A scheduled run succeeds while the same agent fails on direct creation**

An agent can start normally from a Claude Managed Agents (beta) deployment, scheduled or run manually, and still draw a 400 error when a session for it is created directly in the same `limited` environment. In the deployment's session, a web tool gets no content from certain hosts. A session update introducing the same problem is also rejected with a 400. The cause is an enabled web tool whose `allowed_domains` has an entry that the environment's `allowed_hosts` does not cover.